The `tasks/get` response in SEP-2663, the MCP Tasks Extension proposal created 2026-04-27, reports the state of an asynchronous task. The server MUST check the task's status and return a `Task` object that carries that status. A `working` or `cancelled` task comes back with no additional payload. An `input_required` task adds `inputRequests`, the outstanding server-to-client requests. A `completed` task adds `result`, which holds the final result. A `failed` task adds the error that occurred during execution. SEP-2663 records the design as accepted, while the current Model Context Protocol specification is authoritative.